Two questions come up in a Compliance API retry loop: how long to wait, and whether to try again at all. For a 429 Too Many Requests, the wait in seconds is given by the `retry-after` response header. Whether to repeat a call that ended in 500 Internal Server Error depends on a different header, which also blocks retries of 502, 503, 504 and 529 when it reads `false`. That second header is `x-should-retry`.